**Which exception should I catch in Python when a Managed Agents budget update sets the cap too low, and what does the error say?**

Catch `anthropic.BadRequestError`. If `client.beta.sessions.update` sets `max_list_cost` at or below the list cost the session has consumed, the API returns a 400 of type `invalid_request_error` with this message: "`budget.max_list_cost` must be greater than the session's consumed list cost".

The code below asks for a one-cent cap on `session`, a budgeted session that has spent more than that:

```python
import anthropic

client = anthropic.Anthropic()
BETAS = ["managed-agents-2026-04-01"]

try:
    client.beta.sessions.update(
        session.id,
        budget={"type": "limit", "max_list_cost": {"currency": "USD", "amount": "1"}},
        betas=BETAS,
    )
except anthropic.BadRequestError as e:
    print("lower rejected:", e.message)
```

To choose a valid value, read `usage.list_cost` from `client.beta.sessions.retrieve` and set the cap above it. The `budget` parameter needs `anthropic>=0.121.0`.